**Briefing: What the Gainsight Community MCP Claims to Do, and Its Analytics and Search Tools**

*Subject.* The Gainsight Community MCP is listed in the Claude marketplace under the name Gainsight (Customer Communities). It links a Customer Community to Claude.

*Stated capabilities.* The listing makes two claims, each covering three tasks. The first concerns what a user can get through natural language: unanswered questions can be surfaced, content gaps identified and engagement trends pulled from the Customer Community. The second concerns what no longer depends on a custom export. In the listing's words, users can "Review moderation queues, browse leaderboards, and audit community structure without waiting on a custom export."

*Analytics tools.* Six of the plugin's tools begin with `analytics_`. In alphabetical order they are:

1. `analytics_audience`
2. `analytics_community_health`
3. `analytics_content_performance`
4. `analytics_individual_user_profile`
5. `analytics_product_ideas`
6. `analytics_user_trends`

Their names refer to the audience, the health of the community, the performance of content, the profile of an individual user, product ideas and user trends.

*Search tools.* Three further tools begin with `search_`:

1. `search_analytics`
2. `search_discussions`
3. `search_unified`

*Points to retain.* The listing's six tasks divide evenly. Finding unanswered questions, content gaps and engagement trends is tied to natural language, while checking moderation queues, leaderboards and community structure is tied to skipping the wait for a custom export.